**Q: Am I right that the 3-statement-model skill treats five forecast years as the normal horizon?**

A: Yes. The 3-statement-model skill in Anthropic's anthropics/financial-services repository says that templates typically project 5 years forward from the last historical year. The word "typically" matters, since the skill is describing the usual template that Claude is asked to complete. Two checks accompany the projection period. Claude verifies that historical columns, marked (A), are clearly separated from projected columns, marked (E). It also confirms that the columns use fiscal year notation, for example FY2024A for an actual year and FY2025E for an estimated one.